**Q: I'm new to Anthropic's data plugin. When the data-context-extractor skill generates a skill for me, how does it handle the fact that my warehouse speaks its own flavor of SQL?**

The data-context-extractor skill, part of the data plugin in Anthropic's knowledge-work-plugins GitHub repository, carries a SQL dialect reference file at `references/sql-dialects.md`. That file instructs Claude to pick the dialect notes that match the user's data warehouse and include them in the skill it generates. Five dialect groups are covered: BigQuery, Snowflake, PostgreSQL/Redshift, Databricks/Spark SQL and MySQL. PostgreSQL and Redshift share one set of notes, as do Databricks and Spark SQL. If your warehouse is Snowflake, for example, the generated skill receives the Snowflake notes on table references, safe division, date functions and similar topics.